/close-migration is the Arfiti plugin's command for finalizing an ERP (enterprise resource planning) migration. Run in Claude, it performs the final verification, presents a summary of the migration and advises on next steps for going live with Arfiti. Migration from another system is one of the areas that the plugin's Claude marketplace listing names.